The **Claude for Microsoft 365** switch sits under Product availability in Claude for Government and turns on the Office add-in of the same name, which is in early access. The switch is off by default. The agency's Claude for Government administrators turn it on, either for everyone or for one group, before the add-in is deployed. As long as it stays off, users who sign in from the add-in are told that Claude for Microsoft 365 is not turned on for their organization.